Anthropic's interactive tutorial at https://github.com/anthropics/prompt-eng-interactive-tutorial walks through prompt engineering fundamentals with many examples. Its material was written for Claude 3 models, and that origin sets a rule for using it. Wherever the tutorial and Anthropic's "Prompting best practices" page differ, the best practices page is the one to follow. That page is the living reference and carries tuning guidance for Claude's latest models.